**Before I ship this: what's the minimum checklist for a Claude Messages API call that uses an Agent Skill? I don't want to miss a piece.**

Three items have to be in the same request. First, `model` must be a model that supports the code execution tool, such as `claude-opus-5-6`. Second, the Agent Skill (packaged expertise for a task such as building a Word document) must be named in `container.skills`. Third, the code execution tool must be enabled in `tools`, because Skills require code execution. In the Python SDK, these are the three arguments to `client.messages.create`:

```python
model="claude-opus-5-6",
container={
    "skills": [{"type": "anthropic", "skill_id": "docx", "version": "latest"}]
},
tools=[{"type": "code_execution_20260521", "name": "code_execution"}],
```

Send `max_tokens` and `messages` alongside them.